**`formatted_messages` in the Deepgram notebook**

`formatted_messages` is the list passed as the `messages` argument of `client.messages.create` in the Claude Cookbook's Deepgram notebook (April 10, 2024), which uses the Anthropic Python SDK. The list has exactly one entry: a message with role `user` whose content is `message_text`, the full audio transcript. It carries no instructions. The description of the task, writing interview questions, travels separately in the `system` parameter.

```python
formatted_messages = [{"role": "user", "content": message_text}]

response = client.messages.create(
    model="claude-opus-5-5",
    max_tokens=1000,
    system="...",  # task instructions
    messages=formatted_messages,
)
```